As a reference for terminology, the Claude Platform Glossary serves developers who need to look something up. It lists key terms and concepts, and its reach covers two subjects: working with Claude and working with language models. The Glossary is counted among the platform's learning resources and can be opened at https://platform.claude.com/docs/en/about-claude/glossary.